**Why did micro1 pick Claude over other models?**

micro1, a recruiting company that runs AI-powered technical interviews, evaluated multiple AI models before selecting Claude. Anthropic's case study says micro1 cited three factors. The first was Claude's superior understanding of technical concepts. The second was a straightforward implementation process. The third was Claude's ethical foundation, which aligned with micro1's own values. These are micro1's reasons as reported in the case study, drawn from its own evaluation of the models.